**Upgrade note: what changes for `pause_turn` at `anthropic` 1.1.0 and `@anthropic-ai/sdk` 0.121.0**

This note is for Python and TypeScript teams that use the Claude SDK tool runner (beta), the helper that repeats requests and executes tool functions, together with server-side tools such as code execution or web search.

*Background.* The Claude API drives server-side tools in its own sampling loop, which has an iteration limit. A response that reaches the limit has `stop_reason: "pause_turn"`: the work is incomplete, and a further request continues it.

| | Earlier releases | Python `anthropic` 1.1.0+, TypeScript `@anthropic-ai/sdk` 0.121.0+ |
|---|---|---|
| Runner meets `pause_turn` | Ends, and returns the paused turn as the final message | Resumes by itself |
| What your code sees | No error | Each resume counted toward `max_iterations` |
| Your job | Handle `pause_turn` in a manual loop | Review `max_iterations` |

*Before upgrading.* Check the installed version first, since an old runner's paused result arrives with no exception to flag it. A project that has to stay on an earlier release needs a manual loop for these turns.

*After upgrading.* Revisit the `max_iterations` value. A run that pauses three times spends three iterations on resumes alone, so a limit sized only for rounds of your own tool calls may now be reached sooner than planned.

*Unchanged by the upgrade.* The runner invokes your functions whenever Claude requests them, without asking anyone first. Tools that send email, modify a database or make a financial transaction need input validation, and their destructive operations need human approval before they run.